Owen manages IT for a regional bookstore chain. A colleague asks to link Claude to the company's email platform, and Owen has two questions: will she have to type her login secret into a chat, and can she limit what Claude reaches?

For the Customer.io connector, the user's Customer.io password never passes through Claude. His colleague signs in with OAuth, the sign-in method through which the connector gets its access. At the time of connecting, she chooses the accounts, the workspaces, and the permission scopes, which set what Claude is permitted to do. If the bookstore has several Customer.io workspaces and she works in one, that connection step is where she makes the selection. Owen can tell her to decide on accounts, workspaces, and scopes before she starts.